**`UserProfileExternalUserDetails` (Claude API, User Profiles)**

`UserProfileExternalUserDetails` is an object in the Claude API that holds details about the entity a user profile represents. A user profile is a platform's registration of one of its end customers. The details are recorded as the platform states them, and Anthropic does not verify them. Every field of the object is present, and each one is `null` until the platform supplies a value for it.

```
UserProfileExternalUserDetails object
```